**If I make access tokens short-lived, won't auto-connected Claude users get asked to log in again all day?**

They won't be prompted. Under Enterprise Managed Auth, the auto-connect feature for connectors on Claude Team and Enterprise plans, Claude gets an access token by presenting your authorization server with an identity assertion, which is a signed JWT. When that access token expires, Claude exchanges a new assertion for another token without any user interaction.

A short lifetime such as one hour therefore works. Report the lifetime in the `expires_in` field of your token response, and don't issue a refresh token for the JWT bearer grant.